**Q: I deleted a customer's user profile, and now Anthropic refuses to activate their EFS bucket. Should I keep retrying the activation?**

The fix is a fresh registration. For a platform offering Enterprise Frontier Safeguards (EFS) to its customers on Claude Platform, a bucket activation that is refused after you deleted the customer's user profile is handled like this:

1. Delete the bucket's registration.
2. Register the customer's bucket again, this time with their current user profile. Use a new bucket name.
3. Send your customer the new file and commands from **Finish setup**.

Don't skip the handoff in step 3: your customer needs the file and commands from the new registration.